**Telling Get User which member to return**

To select which organization member comes back from the Claude API's beta Get User endpoint, a caller writes that member's ID into the final segment of the URL. The ID travels as a string inside the path itself. In the endpoint's definition, `GET /v1/organizations/users/{user_id}`, that segment is the single path parameter, and it is called `user_id`. A shell command can fill it from a variable:

```
https://api.anthropic.com/v1/organizations/users/$USER_ID
```